**Isn't the system prompt behind claude.ai kept secret? I've seen forum posts trying to coax it out of Haiku 5.5.**

There's nothing to coax out, because Anthropic publishes it. The system prompt that Claude Haiku 5.5 uses on claude.ai and in the Claude apps appears in the Claude Platform release notes:

https://platform.claude.com/docs/en/release-notes/system-prompts/claude-haiku-5-5

A system prompt is the set of instructions a model runs with, and this particular one is the prompt for Claude Haiku 5.5 on claude.ai and the Claude apps. If your goal is to write better prompts for your own `claude-haiku-5-5` integration, also read the guide "Prompting Claude Haiku 5.5", which describes behavioral differences and prompting patterns specific to this model.